How much a Claude Sonnet 5.6 request costs, and how much the model reasons before replying, depend mainly on one setting. Since this model never runs without adaptive thinking, a developer tunes those two things through the effort parameter, sent as `output_config.effort` in the Messages API. A developer who wants a different level later in the same conversation, without losing the prompt cache, uses per-message effort, which works only on supported platforms.